**Briefing: Cloud SIEM in the Sumo Logic Plugin for Claude**

**Context.** The Sumo Logic plugin, listed in the Claude marketplace, links Claude with a Sumo Logic environment. Through natural language, users can query logs, search alerts, manage operational dashboards and investigate security insights. The security work falls under the capability called Cloud SIEM, where SIEM stands for security information and event management. It covers two kinds of object: insights and detection rules.

**Insights.** Security insights can be listed and investigated by severity, by entity or by status. Three tools retrieve them: `insights___getAllInsights`, `insights___getInsight` and `insights___getInsights`. Two further tools change an insight. Its status is updated with `insights___updateInsightStatus`, and its assignee is updated with `insights___updateInsightAssignee`.

**Detection rules.** The plugin can both query detection rules and create them. Two kinds of rule are named in the listing, match rules and threshold rules. Querying goes through `rules___getRule` and `rules___getRules`. Creation has one tool per kind: `rules___createTemplatedMatchRule` for match rules and `rules___createThresholdRule` for threshold rules.

**How the two groups differ.** Both groups let a user read existing items, but their write operations are of different types. The `insights` tools that write are updates to something that already exists, namely an insight's status or assignee. The `rules` tools that write create something new. Together the two groups account for nine tools, five for insights and four for rules.